**Q: A positive gap in TRES Finance reconciliation means there's more on-chain than my books show, correct?**

It is the other way round. According to the tres-recon-gaps skill in the TRES Finance plugin for Claude Code, the gap is defined as:

```
gap = calculatedBalance − historicalBalance
```

A positive value means the ledger has more than on-chain. A negative value means the ledger has less than on-chain. For example, with a `calculatedBalance` of 12 and a `historicalBalance` of 10, the gap is +2 and the ledger is the larger figure. Swap the numbers and the gap is −2, which is the case you described, where the chain shows more than the books.